An Anthropic SDK middleware can be written as a function. Among its parameters are the outgoing request and the next handler. The next handler is the following middleware in the chain; for the last middleware, it is the handler that sends the request with the HTTP client. In this Python example, `request` is the outgoing request and `call_next` is the next handler.

```python
from typing import Any

from anthropic import APIRequest, APIResponse, CallNext


def pass_through(request: APIRequest, call_next: CallNext) -> APIResponse[Any]:
    return call_next(request)
```